**How do I pause deliveries to an Anthropic organization webhook from Terraform? Is there a flag?**

There is no Terraform flag for that. The `anthropic_beta_organization_webhook` resource in the Anthropic Terraform provider exposes `state` as a read-only attribute that says whether deliveries are sent to the endpoint, with the value "enabled" or "disabled". Terraform reports it but does not change it. To disable an endpoint, use the API. The API is also the way to enable an endpoint again after the API has disabled it, in which case the `disabled_reason` attribute explains why.